**Q: I'm building a per-user dashboard from our Claude for M365 telemetry. Our OpenTelemetry collector comes from an admin-managed settings document. Which fields say who did what, and why do some model calls have no user?**

For a collector delivered by an administrator-managed settings document, each turn's spans and log records name the signed-in member as `user.email` and `user.account_uuid`. With a Claude for Government sign-in, they also name the organization as `organization.id`. The calls with no user fit the one exception: a model call that Claude makes while running a tool is reported with the model and token counts only, so it carries no member or organization attributes for your dashboard to group on.